**Glossary of terms in hillclimb eval reporting**

The hillclimb tooling in the Claude API skill turns eval runs into an HTML report. These terms describe its parts under the hillclimb state schema (v2).

**Adapter.** Code that reads a run directory and produces the state. Its whole obligation is `adapter.load(path) -> dict`, where the dict matches the schema.

**Renderer.** The component that produces `report.html` from the state. It has no opinion about where the data came from, and the adapter signature above is the only contract between the two.

**`report.html`.** The page that the builder generates, and the deliverable of the tooling. The `build-eval` grading sign-off takes place on it. A page written by hand under another name does not take over that role.

**Aggregate.** Any summary figure in the report UI. Each one is calculated from `examples[].results` at render time.

**`variants[].metrics`.** Per-variant values that act as a fallback. The renderer uses one only when its metric is missing from the `scores` of every example.

**`SplitScore`.** An object with a number called `score`. It may also hold the numbers `ci_lo`, `ci_hi` and `n`, and the boolean `significant`; those four are optional.

**`Turn`.** One entry in a transcript. Its `role` takes one of five values: `"system"`, `"user"`, `"assistant"`, `"tool_call"` or `"tool_result"`.

**Tool turn.** A `Turn` whose role is `"tool_call"` or `"tool_result"`. Its `content` is a string holding the pretty-printed arguments or the pretty-printed result, and the optional `name` field identifies the tool.